Presume a bug first: that is the stance toward any eval number for a Claude-powered app that seems better than it could plausibly be. The presumption lifts only after a developer verifies the figure manually against the per-case values. Since a phantom result can pass for a breakthrough, `/claude-api hillclimb` does not leave the verification to chance, and makes the manual cross-check of the headline number a deliberate step of the process.